A strict tool call is a call to a Claude API tool marked `strict: true`. If the response stops early, such a call is handled in one of two ways. A call that doesn't match its schema is left out, together with the calls after it, and on a stream its block can stay open. At a stop sequence, a refusal or the context window limit, a cut-off call that does match can be kept, though a value in it can be incomplete. Gate execution on the stop reason, as in this Python check on a `client.messages.create` response:

```python
if response.stop_reason != "tool_use":
    print(f"Not running tools: {response.stop_reason}")
```